**Since moving to the Anthropic Go SDK v2, our requests carry headers that nobody added in code. Where could they come from?**

Look for `ANTHROPIC_CUSTOM_HEADERS` in the process environment. In v2 that variable applies to every client that `anthropic.NewClient` builds. Version 1 read it only when neither the environment nor a profile on disk held a credential, so on a machine with `ANTHROPIC_API_KEY` set it had no effect, and an old value may have gone unnoticed until now. `ANTHROPIC_WEBHOOK_SIGNING_KEY` changed in the same way: v1 read it under that same condition, and v2 applies it to every client from `NewClient`. Review both values and unset any you don't want applied.